**Is there a grace period before offboarded people leave the users list?**

*I assumed departed members linger for a while with some inactive flag. My sync depends on that.*

They don't linger. The Compliance API's List organization users endpoint shows a user only while they are an active member of the organization, and removed users are dropped from the list immediately. Your sync should treat absence from a fully paged list as the sign that someone is no longer a member.

Their past activity is still available. It remains queryable through the Activity Feed for the full retention window, indexed by the same `user_...` ID, which you can pass in the `actor_ids[]` filter. Storing IDs from earlier listings gives you that value after the person is removed.